**Other places sec-default holds the plain prompt**

Claude Code's sec-default mod holds the plain prompt, an ask that names nothing and that no host answers, over a person's plugin's allow wherever managed settings set permission policy. It also holds it in five further situations: a cloud session, a session its starter holds to auto, a host that restricts personal config, a session where `--settings` set `permissions.disableBypassPermissionsMode`, and a read that fails. Anywhere else, the plugin's allow settles the prompt, and no notice is shown.